`upcoming_runs_at`, nested under `schedule` in the response to creating a Claude Managed Agents (beta) scheduled deployment, gives the next fire times as UTC timestamps. Reading it confirms that the cron expression and timezone were parsed as intended. For `"0 20 * * 5"` in `America/New_York`, an example value is:

```json
"upcoming_runs_at": ["2026-05-09T00:00:00Z", "2026-05-16T00:00:00Z", "2026-05-23T00:00:00Z"]
```

The list reflects the exact configured schedule. Actual execution is jittered by up to 15% of the interval between runs, with a floor of 5 seconds and a cap of 9 minutes.